**Q: I want @Claude to follow some house rules, and maybe different ones for one particular team's channel. Where can I write that kind of thing, and what happens to the text?**

The feature you want is custom instructions. In @Claude's configuration, these are free text appended to Claude's system prompt for sessions under a given agent, agent scope or profile. There are four places to set them: the org-level agent, a workspace agent scope, a channel agent scope, and an identity profile, where the text is called an instructions addendum. For your case, the general house rules could go on the org-level agent and the team's rules on that channel's agent scope.